**Enabling a Claude API federation rule in some workspaces or in all of them**

For a federation rule limited to chosen workspaces, supply `workspace_id` when creating it and add others later with the `/federation_rules/{federation_rule_id}/workspaces` sub-resource. For a rule that should cover the whole organization, future workspaces included, the Claude API has a single boolean that also removes the need for `workspace_id`. While that boolean is true, token exchange disregards `workspace_ids`, although the list may still hold entries. The field is `applies_to_all_workspaces`.